`sample-turns-expected-output.md`, a test fixture in claude-code-action, shows how tool calls are rendered in a "Claude Code Report". Each call gets a `### 🔧` heading with the tool name in backticks, such as `Read`, `Edit` or `mcp__github__add_pull_request_review_comment`, and its parameters follow as a JSON code block. The fixture puts a multi-line result in a code block under `**Result:**` and one-line results inline after `**→**`. An italic token usage line ends each turn. Its `Read` call begins this way, with a sample path:

````markdown
### 🔧 `Read`

**Parameters:**
```json
{
  "file_path": "/path/to/sample/file.py"
}
```
````